**Q: On the stock price chart in the S&P Global earnings preview, does the red or green earnings marker just depend on whether the move text begins with a minus sign?**

Yes. In the report template for the S&P Global plugin's earnings-preview-beta skill (anthropics/financial-services repository), `createAnnotatedPriceChart(canvasId, labels, prices, earningsDates, ticker)` plots daily closing prices and draws a dashed vertical line at each earnings date. Each date is an object with `date`, `label` and `move`:

```js
{ date: '2025-05-15', label: 'Q1 FY26', move: '+3.2%' },
{ date: '2025-08-15', label: 'Q2 FY26', move: '-1.8%' }
```

The helper tests `ed.move.startsWith('-')`: true gives a red line, and anything else gives green. Label positions alternate between `'start'` and `'end'` from one earnings date to the next.